**Q: Short version, please: what are Anthropic's best practices for the instructions in a Claude skill?**

Anthropic's guide to building skills for Claude lists four for the Markdown instructions in SKILL.md:

1. **Be specific and actionable.** Its good sample gives an exact command and names likely failures.
2. **Include error handling.** Its sample walks through recovering from a failed MCP connection.
3. **Reference bundled resources clearly.** Its sample names a file in `references/` and says when to read it and what it holds.
4. **Use progressive disclosure.** Keep SKILL.md to core instructions, move detailed documentation to `references/`, and link to it.